**How a Claude Design design system applies to projects**

An organization's design system in Claude Design applies automatically to all projects created within that organization once a designer has set it up. Other team members don't need to upload brand assets, and they can simply start creating. Organizations aren't limited to a single one either. Claude Design allows multiple design systems, which suits a company with different brands or sub-teams.